Over two years, an automation lead named Dolores has built up a collection of reusable workflows and small utilities for her retail company's support team. Now a developer in another department asks whether any of it can be reached from an application that lives outside her automation platform.

If that work is in Tines, the Tines plugin's listing in the Claude marketplace speaks to the question. According to the listing, users can connect three kinds of things in Tines: templates, send-to-story workflows and custom tools. They can then make these accessible to external MCP clients, meaning clients outside Tines that connect to an MCP server. The listing pairs this with building custom MCP servers in Tines. Dolores can therefore sort her collection into those three categories and ask the developer whether his application is an MCP client.